# Design note: plugin reloads with and without an interactive terminal

Claude Code's `/reload-plugins` command, which applies plugin changes to a session that is already running, behaves differently depending on the kind of session. Since v2.1.260 it also works where there is no interactive terminal, such as the desktop app, the Agent SDK, and non-interactive mode with `-p`. Three differences apply there.

**Who can send the command.** It must be typed into the session by you, as in the `-p` prompt or the desktop app's prompt box. If it reaches the session by another route, such as Remote Control or a message relayed from Slack, no plugin is reloaded and the answer is `/reload-plugins isn't available over a remote connection in this session.`

**What happens to MCP servers.** The reload neither connects nor disconnects plugin MCP servers. A server that a plugin change adds or removes comes or goes in your next session.

**What the summary shows.** The usual result line is this one:

```text
Reloaded: N plugins · N skills · N agents · N hooks · N plugin MCP servers · N plugin LSP servers
```

Without an interactive terminal, the `N plugin MCP servers` part is dropped. Every active plugin is reloaded in either kind of session, and load failures append `N errors during load. Run /plugin for details.`

As a practical example, a desktop app user on v2.1.260 or later who edits a plugin's skill can type `/reload-plugins` in the prompt box and keep working. If that user enables a plugin whose MCP server is needed, the server becomes available after starting a new session.